Total revenue and net income tell a finance student very little about the company she picked for her capstone project. Her professor has asked which business lines bring in the money and which operating measures are particular to that company.

The Fiscal.ai server for Claude, listed on the Claude marketplace, goes past core financials. It provides three further kinds of data. The first is company-specific KPIs, or key performance indicators, which are measures particular to one business. The second is revenue segments, which break total revenue into its parts. The third is adjusted metrics. Revenue segments answer the professor's question about business lines, and company-specific KPIs answer the question about operating measures. The student can add Fiscal.ai from its marketplace page with the "Add to Claude" button.